Class 8, the duplicate key, has no automatic fix in the Claude for Manufacturing data-consolidate skill. Its reference puts it firmly: "None automatic, ever. Never silently pick one." When a key collides where it should be unique, Claude is told to surface both rows with their full values and let the user say which is real. According to the reference, summing the rows and picking the larger are both wrong, and both are invisible once done.